Twenty ideas for an AI trial sit on an operations analyst's whiteboard, and she needs a way to sort them. Anthropic's Claude Cowork deployment guide says good pilot candidates fall into one or a few of four categories.

The first is high-volume, high-repetition work, which happens dozens of times a week and follows a knowable pattern, like meeting prep docs or data pulls. The second is information-dense synthesis, where a human acts as the integration layer between systems, as in pipeline reviews, regulatory monitoring and quarterly financial reports. The third is bottleneck-creating work, such as legal reviews of marketing blogs or creative briefs; speeding up this cross-functional work unblocks everyone downstream. The fourth is expertise-dependent but process-driven work, which only the best people do well today.

She can tag each idea with the categories it matches and keep the ones that fit at least one.